A museum education officer has used Claude to build a guide for visiting school groups, and she now wants somewhere to put it so that teachers can open it and her colleagues can work on it with her. She searches the Claude marketplace and finds Docfarm, a plugin listed at claude.com/marketplace/plugins/docfarm. Its listing describes its purpose as hosting, sharing, tracking and collaborating on anything built with AI, which covers both of her needs. Docfarm's slogan states the division of work: "Create with Claude, share with Docfarm." The guide gets made in Claude, and Docfarm handles its distribution. To start, she uses the "Add to Claude" button on the Docfarm listing page.